**The async job is done, so I removed the tool from `tools`. Now I get a 400. Why?**

Finishing the call doesn't free you to drop the definition. With async tools on the Claude Messages API, once a call has been answered with a `tool_result` of `status: "running"`, that tool's definition must appear in every later request of the conversation. The requirement continues after the call has ended with its final result, and a request without the definition returns a 400 error.

Put the definition back in `tools` and leave it there for the rest of the conversation. If you removed it to keep Claude from calling it again, keep the definition and withdraw a custom tool with a `tool_removal` block, part of the beta for mid-conversation tool changes, on models that have them.